**`immediate: true` on a Claude Code mod command**

`immediate: true` is a field for the `$.command.register` call in a Claude Code mod. It lets the user's slash command run while Claude is working. The field goes in the registration, which the mod makes in its `session.start` hook. It conflicts with one other feature: hiding a command's text from Claude with `isTextDisplayOnly: true` requires `immediate` to be left off the registration. In JavaScript:

```javascript
on('session.start', async ($, e, next) => {
  await $.command.register({ name: 'standup', description: 'Summarize what changed today', argumentHint: '[days]', immediate: true })
  return next(e)
})
```